**List Connector RBAC Roles (Claude Platform, beta Organization API)**

List Connector RBAC Roles is a GET endpoint in the beta Organization API on the Claude Platform. RBAC stands for role-based access control. For a single Connector, the endpoint lists what each of the organization's RBAC Roles grants. The Connector is named by its ID in the path, followed by the `rbac_roles` segment:

```
GET /v1/organizations/connectors/{connector_id}/rbac_roles
```